**Certificates and TLS inspection for Claude Code on Claude for Government**

TLS inspection can mean that devices need the agency's certificate authority bundle. When Claude Code connects to Claude for Government, certificate checking has to remain on in that case too, and the bundle's path is supplied through the managed `env` block. The path goes in `NODE_EXTRA_CA_CERTS`, which stays in the block as an empty string if no bundle is needed. The entry that keeps checking active is `NODE_TLS_REJECT_UNAUTHORIZED`, and it must hold `"1"`.

```json
"NODE_TLS_REJECT_UNAUTHORIZED": "1",
"NODE_EXTRA_CA_CERTS": ""
```